Under the token bucket algorithm, which the Claude API applies for rate limiting, capacity refills continuously. An organization's available capacity climbs back toward its maximum limit and stops there. Nothing resets at fixed intervals, so a rate limit, the cap on requests over a defined period, does not work as a counter that returns to full at the start of each minute.